**What invoiced billing changes once testing is done**

Under invoiced billing, Anthropic invoices the app owner's organization for API usage and no prepaid credits are bought. A Linked billing app (beta, Claude Platform OAuth) from such an organization still goes through testing, then departs from the usual path on three points:

1. Anthropic doesn't review it, so publishing makes it live.
2. Publishing requires neither a proven domain nor a homepage, though client authentication must already be set up.
3. Changes to the live app save without a domain check, confirmation, or review.